**How to launch Zoom Contact Center channels with the native SDK**

These steps come from two scenarios in the contact-center skill of the Zoom plugin, a partner-built plugin in Anthropic's knowledge-work-plugins repository.

*Launching chat or video from a customer mobile app*

The aim is a customer mobile app that can start chat or video and recover when it is interrupted.

1. At app startup, initialize the SDK context.
2. Build a `ZoomCCItem` for the channel you are opening.
3. Initialize the service, attach your delegates or listeners to it, and launch the UI.
4. For video, handle the disconnect/rejoin links.
5. End the flow and release the service resources.

*Choosing the channel at runtime*

The campaign-mode channel router scenario covers the case where the channel is decided at runtime, per campaign. The choices it names are chat, video, ZVA and scheduled callback.

1. Fetch the campaigns by API key.
2. Inspect the channels on the campaign.
3. Build an item specific to the chosen channel, with campaign mode.
4. Before opening the new channel, release any previous service that conflicts with it.

Both procedures build an item for a channel, and both release a service, but they differ in when the release happens. In the mobile chat and video flow, release is the closing step, done when the flow ends. In the router, release comes ahead of a launch: the earlier conflicting service has to be released before the new channel is opened. The router also puts two steps in front of building the item, fetching campaigns and inspecting their channels.